Translators at a subtitling studio still use a glossary plugin that a former colleague built for herself and shared with them. Its terms are outdated, and the tooling developer looks for a switch that hides it for a while.

No such switch exists for a member-owned plugin, meaning one that belongs to a person and not to the organization. The Claude Enterprise Plugins API can withhold such a plugin only by deleting it with `DELETE /v1/organizations/plugins/{plugin_id}` (scope `write:plugins`), and only if its marketplace is `manual`. The call works even though the owner has left the organization.

The result is permanent. The plugin's shares are withdrawn, so the translators lose it, and it disappears for its owner as well. `GET /v1/organizations/plugins/{plugin_id}/shares` shows beforehand who it was shared with. An organization-owned plugin behaves differently on delete: its installation settings are removed with it.